**I'm on Windows and I've seen two different commands for installing Claude Code. Are they interchangeable?**

They aren't. Each Windows shell has its own Claude Code install command, so pick the one that matches the window you have open. PowerShell uses this one:

```powershell
irm https://claude.ai/install.ps1 | iex
```

CMD, the Command Prompt, needs this longer line:

```batch
curl -fsSL https://claude.ai/install.cmd -o install.cmd && install.cmd && del install.cmd
```

Pasting one shell's command into the other produces errors. CMD answers the PowerShell line with `'irm' is not recognized`, and PowerShell answers the CMD line with `The token '&&' is not a valid statement separator`. Copy the whole command in either case, since the download portion alone prints the script and installs nothing.